Module gap tracing, explicit agent handoffs, reusable engines and principal-level domain architecture are the four offerings named in one plugin's listing in the Claude marketplace on claude.com. That listing groups them under the phrase "Principal Driven Domain Design". The plugin it describes is titled Domain Driven Design, and the four items are what its listing claims it provides.